An IT administrator, Rosa, is cataloguing the local servers that her department's assistant launches. A developer asks her to label each one "modern" or "legacy", and she starts sorting them by how recently each was installed.

Install date is not the test. In the backward-compatibility rules of the Model Context Protocol (MCP) stdio transport, specification 2026-07-28, modern versions are those that use per-request metadata, and a legacy version is one that requires an `initialize` handshake. With per-request metadata on stdio, the protocol version, per-request capabilities and optional client identity travel inline in `_meta.io.modelcontextprotocol/*` fields. Rosa can ask the developer to send each server a `server/discover` probe. A `DiscoverResult`, or a recognized modern error such as `UnsupportedProtocolVersionError`, marks it modern. Any other error, or no response within a reasonable timeout, marks it legacy.